**October 7, 2026 and the older SSO gateway setting in Claude Desktop**

October 7, 2026 divides Claude Desktop releases in how they handle the older `"sso"` gateway authentication scheme in managed configuration. Releases before v2.26454.0 no longer read it from that date on. Version 2.26454.0 (2026-10-06) and its successors go on treating it as `inferenceCredentialKind: "interactive"`, as long as `inferenceCredentialKind` itself is unset. That release marked the old form deprecated without naming an end date. Configurations should use `inferenceCredentialKind: "interactive"` in place of the deprecated spelling, `inferenceGatewayAuthScheme: "sso"`.